The Planning Center connection to Claude works on a per-user basis. According to its listing in the Claude marketplace, each user connects with their own Planning Center account. As a result, Claude only sees what that user's Planning Center permissions allow. Data that lies outside a person's permissions in Planning Center is therefore outside what Claude sees for that person.